Claude Haiku 5.5 and Claude Haiku 4.5 treat cached conversation history differently in one thinking scenario. Haiku 5.5 preserves thinking blocks by default and keeps its messages cache, as do all Fable and Mythos models, Opus models from Claude Opus 4.5 on, and Sonnet models from Claude Sonnet 4.6 on. Haiku 4.5, like other models outside that group, has earlier cached thinking blocks stripped and loses the cached messages after them. Cached tools and system content survive either way. The scenario, in Claude prompt caching terms, is passing non-tool results to a request with thinking.